Batch Processing and cost optimization (the `cost-optimize` workflow) are where a Claude API workload belongs when nobody is waiting for its result. Latency optimization aims at a shorter time per completed task, and it is the wrong workflow for such a case. An application with both an interactive path and a nightly job should treat the two kinds of traffic separately.